`/usage` in the Claude Code VS Code extension changed behavior in version 2.1.120 (April 28, 2026): it opened the native Account & Usage dialog, where it had previously returned the session cost as plain text. The same release also changed voice dictation in the VS Code extension, which began respecting the `language` setting stored in `~/.claude/settings.json`.